**Two values of `usage.fallback_credit.status`**

In the response to a retry, `usage.fallback_credit.status` shows what happened to the refusal's token under Claude's fallback credit beta (`fallback-credit-2026-07-01`). It is the field to read when the retry succeeded and a cache write was billed anyway.

- `not_applied`: a check failed, and the accompanying `reason` names which one.
- `redeemed`: the credit was granted, but it extends only to the portion that the first model read from its cache.

Either value can therefore appear alongside a cache write charge.